Shell commands in a Claude Desktop on 3P Code session running inside WSL are able to read the Windows drives under `/mnt`, even with a workspace folder list in place. An administrator can hide the drives, except for `/mnt` folders on the list, by setting `blockReadsOutsideWorkingDirectories`, although users keep the ability to open them again. Such a session needs two programs in the distro to start, bubblewrap and socat. The folder list is evaluated inside the distro, where `~` additionally refers to the distro user's home. All of this describes WSL sessions started under `allowedWorkspaceFolders`.